**Aren't `output_dtype` and `output_dimension` two names for the same size knob in Voyage AI? I keep mixing them up.**

They are separate parameters that shrink embeddings in different ways. `output_dtype` controls quantization, meaning it lowers the precision of each value, for example from 32-bit floats to 8-bit integers or single bits. It works on supported models only. `output_dimension` controls how many dimensions come back, and it applies to models that support multiple output dimensions, such as `voyage-code-4`.

This Python call with the `voyageai` package asks for 256 dimensions instead of that model's default 1024:

```python
import voyageai

vo = voyageai.Client()
embd = vo.embed(
    ["Sample text 1"],
    model="voyage-code-4",
    input_type="document",
    output_dimension=256,
).embeddings
```

Since `output_dtype` is not set here, the values keep the default `float` type.